# How the tax-season-organizer Skill Builds a Federal Estimate

The tax-season-organizer skill belongs to Anthropic's small-business plugin, published in the GitHub repository anthropics/knowledge-work-plugins. Its reference file, gotchas.md, is titled "Good / Bad Patterns" and catalogs common failure modes in tax estimates and 1099 preparation. The plugin's README states that it does not provide financial, tax, legal or HR advice, and that the owner, and where appropriate a qualified professional, should review all outputs before use.

The first failure mode concerns the base to which a tax rate is applied. Multiplying gross revenue by a federal bracket rate gives a figure that gotchas.md calls "wildly wrong." The bracket rate belongs on net profit, meaning revenue minus expenses, after the self-employment (SE) tax deduction has been taken out.

Five calculations make up the method:

```
Net profit     = gross revenue − expenses
SE tax         = net profit × 92.35% × 15.3%
Adjusted net   = net profit − half of the SE tax
Fed. tax est.  = adjusted net × bracket rate
Total          = SE tax + federal tax estimate
```

The half of SE tax subtracted in the third line is the deductible half. The made-up example in gotchas.md uses 22% as the bracket rate.

Business structure affects how the SE tax line applies. According to gotchas.md, SE tax for S-corp shareholders applies only to W-2 wages and not to K-1 distributions, so charging it on an S-corp owner's full income is listed as a bad pattern. The skill therefore has Claude ask the user to confirm the structure before any calculation runs. When the structure remains uncertain, Claude is to default to sole proprietor math and note that assumption.